Tomás, a freelance developer building a book club's video room, stores in-progress captions in a Map but finds the screen doesn't show the new words. He also wonders what to do when a sentence finishes.

The Zoom plugin's React `LiveTranscription` example (anthropics/knowledge-work-plugins, Zoom Video SDK for Web) branches on the `done` flag of the `caption-message` payload. When `done` is true, the caption is final: the key leaves the Map and an entry with `isFinal: true` is appended to state. When `done` is false, the Map entry is set with `isFinal: false`, and a copied array forces a re-render.

```typescript
if (done) {
  interimMap.delete(key);
  setTranscriptions(prev => [...prev, { displayName, text, timestamp, isFinal: true, source }]);
} else {
  interimMap.set(key, { displayName, text, timestamp, isFinal: false, source });
  // Force re-render
  setTranscriptions(prev => [...prev]);
}
```

Here `key` is `` `${userId}-${source}` ``.